**How the compaction response is delivered in the Ruby tool runner**

The compaction response is the message holding the conversation summary that the API returns after `#compact_before_next_turn` is called on the Anthropic Ruby SDK's beta tool runner, with the `compact-2026-09-04` beta. It is delivered like any other message: `#each_message` yields it, `#each_streaming` yields it, and `#next_message` returns it. Unlike ordinary turns, it doesn't count towards the runner's `max_iterations`.